**Q: People can't sign in to our Google connectors in Claude Desktop (third-party deployment, our own OAuth client). Setup shows a reminder about the client. What does it want?**

It wants you to check whether your Google OAuth client is marked for AI agents. According to the notes of Claude Desktop v20.3155.1 (2026-12-24), Google had begun refusing clients that lack this marking, and people then can't sign in to the organization's Google connectors. That release added a reminder about it to the Setup window for third-party (3P) deployments.

The fix happens on Google's side, not in Claude Desktop. Open the Google Cloud console and mark your organization's OAuth client for AI agents. The reminder only prompts you to check the client; you make the change yourself in the console.